**Q: Listing and adding RBAC group members worked with the group ID first, so I wrote `members.remove(rbac_group_id, user_id)` the same way. Why is that wrong?**

The `remove` method has a different signature. In the Anthropic Python SDK, the beta method is `client.beta.organization.rbac_groups.members.remove(user_id, *, rbac_group_id)`. The user's ID comes first, and the `*` makes `rbac_group_id` keyword-only, so it can't be passed by position. By contrast, `members.list` and `members.add` take `rbac_group_id` as their first argument. The call sends DELETE /v1/organizations/rbac_groups/{rbac_group_id}/members/{user_id} to take the user out of the RBAC (role-based access control) group, and it returns a `BetaDeletedRBACGroupMember`.

```python
removed = client.beta.organization.rbac_groups.members.remove(
    user_id,
    rbac_group_id=rbac_group_id,
)
```